AI Fluency for Scientists (beta), a Claude Academy course, starts its exercise on journal AI rules with a survey prompt. Learners go to their course chat and ask Claude:

```
What are three journals in my field that have published AI policies? Link me to their policies, and give me an overview of what the policy is for each.
```

The prompt requests both links and an overview for each of the three journals.